# Decision Guide: RTMS Bot or Meeting SDK Bot?

The partner-built Zoom plugin in Anthropic's anthropics/knowledge-work-plugins repository includes, under its rtms skill, an example guide (`skills/rtms/examples/rtms-bot.md`) for RTMS (Real-Time Media Streams) bots. These bots access a Zoom meeting's audio, video, transcription, screen share and chat while staying out of view. The questions below follow that guide's advice.

**Does the bot need to interact with the meeting?** RTMS bots are read-only services that subscribe to media streams via WebSockets. The guide recommends them when you only need to observe or transcribe and no interaction is needed.

**Should participants see the bot?** An RTMS bot does not appear in the participant list, so it fits when you want invisible operation. For a visible participant bot with full meeting control, the guide points to a Meeting SDK Bot (Linux) instead.

**Whose meetings are processed?** RTMS is also recommended for processing external meetings, on the condition that you have permission.

**How much do resources matter?** Minimal resource usage is the guide's fourth reason to choose RTMS.

**Can you meet the prerequisites?** Choosing RTMS means having all of the following:

- a Zoom app with RTMS features enabled;
- a webhook endpoint that uses HTTPS and is publicly accessible;
- event subscriptions to `meeting.rtms_started` and `meeting.rtms_stopped`;
- the listed scopes, `meeting:read:admin` and `meeting:write:admin` (if triggering via API);
- the RTMS SDK or a native WebSocket implementation.